A consultant maintains admin scripts for several museums, each with its own Claude organization. Before a script changes anything, he wants it to print which organization it is connected to, and he has been pasting secrets into the files to switch between clients.

The Anthropic SDK's default client makes the pasting unnecessary. For calls to the Admin API, Claude Platform's interface for managing an organization, it reads an Admin API key from `ANTHROPIC_API_KEY` or an access token from `ANTHROPIC_AUTH_TOKEN`. He sets the variable in the shell, and the code stays the same.

The organization info endpoint gives him the check he wants. In Python:

```python
client = anthropic.Anthropic()

organization = client.organization.retrieve()

print(f"id: {organization.id}")
print(f"name: {organization.name}")
```

The returned object has `organization.id` and `organization.name`. To use a token, he must unset `ANTHROPIC_API_KEY`, since the SDK sends the key when both variables are set.